**New to this. After I archive an environment with the Claude API, what fields will I see in the response?**

A successful (200) call to the beta Archive Environment endpoint, `POST /v1/environments/{environment_id}/archive`, returns a `BetaEnvironment` object. The documented example has ten top-level fields: `id`, `archived_at`, `config`, `created_at`, `description`, `metadata`, `name`, `type`, `updated_at` and `scope`. Here it is with the `config` object left out:

```json
{
  "id": "env_011CZkZ9X2dpNyB7HsEFoRfW",
  "archived_at": null,
  "created_at": "2026-03-15T10:00:00Z",
  "description": "Python environment with data-analysis packages.",
  "metadata": {},
  "name": "python-data-analysis",
  "type": "environment",
  "updated_at": "2026-03-15T10:00:00Z",
  "scope": "organization"
}
```

The `type` value is `"environment"`, and `scope` is `"organization"` in this sample. The omitted `config` holds the environment's setup, which for this cloud environment includes networking and package settings.